**Data retention step for Claude Opus 5.6: who does it apply to?**

Two groups must meet the data retention requirement of Claude Opus 5.6 (`claude-opus-5-6`): those who have ZDR (zero data retention), and those who use a cloud platform. Either condition is enough.

Your starting model doesn't change this. The step appears for all ten starting models in a Messages API migration, which are Claude Opus 5.5, 5, 4.8, 4.7, 4.6, 4.5, and 4.1, plus Claude Sonnet 5.6, 5.5, and 5. For code coming from Claude Opus 5.5, where thinking and tool choice settings carry over, data retention is one of the two things to check first. The other is whether your code edits earlier turns.